**When to wait out a Claude Desktop bootstrap outage**

Renee's software team depends on hooks and restrictions for Claude Code that she set in the Enterprise Admin Console's JSON. The console is unreachable, Claude Desktop is waiting at launch, and a colleague suggests pasting that JSON into the device profile and cutting the devices loose.

The suggestion is the outage workaround of setting `bootstrapEnabled` to `false`, which makes the app use the profile instead of the configuration delivered from `bootstrapUrl`. It doesn't suit Renee. While `bootstrapEnabled` is `false`, the hooks, restrictions, and other Claude Code settings in the console's JSON don't apply in Claude Desktop, even if the JSON is copied into the profile. Because she relies on them, she should wait for the outage to end.

Organizations that use the Enterprise Admin Console under HIPAA should also wait, because the workaround turns off the app's HIPAA restrictions.